One premium subscriber of a gardening-advice app should get different instructions for a single greenhouse-planning run. The developer's first idea is to put the prompt, the model and the tool list straight into the call that starts the run.

In Claude Managed Agents (beta), that is the wrong place. `model`, `system` and `tools` are fields of `agents.create()`, which defines the agent, a persisted and versioned config. They must not be passed as top-level fields to `sessions.create()`, which starts a session (one run) by referencing an existing agent:

```
agents.create()     model, system, tools
sessions.create()   agent: "agent_abc123"
```

The app's normal prompt, model and tools therefore go on the agent, which is created once. The subscriber's special case has its own mechanism: an override of the agent configuration for that one session.